**After unusually long turns, my Claude API agent seems to lose its earlier cache entry even though I changed nothing in the history. Is there a distance limit?**

Yes, the cache lookback window is 20 blocks. If one turn appends more than 20 positions, the lookback can miss the previous cache entry. Automatic caching, the top-level `cache_control` field with its single breakpoint on the last cacheable block, is the wrong tool for such turns; place explicit `cache_control` markers on content blocks instead.

Count positions carefully before concluding that you're over the limit. A run of consecutive `tool_use` blocks collapses to one position, and a run of `tool_result` blocks does too, so a turn holding many blocks may use far fewer positions than its raw block count suggests.